**Timeline: Jared Sires, from account executive to GTM product manager at Anthropic**

Anthropic told this story in "How one Anthropic seller rebuilt his team's workflows with Claude Code," dated June 5, 2026.

**2024, arrival.** Jared Sires joined Anthropic as a startup account executive. He had never written a line of code or opened a terminal.

**The book grows.** His list of accounts quickly reached 600 or 700. With 10 to 15 customer calls a day, he answered customer emails until 9 or 10 p.m. every night.

**An early experiment.** Using Claude and Apps Script, Google's lightweight development platform, Sires pulled product usage data from internal systems. Claude ranked his accounts each morning by how fast they were growing, which helped him decide where to spend outbound time across 700 accounts.

**CLAFTS.** To deal with the inbox, he turned to Claude Code and built CLAFTS, short for Claude Drafts. The application lives inside Gmail and uses the Claude API to draft replies to customer emails, which wait in the drafts folder for review.

**The first 24 hours of sharing.** Sires posted CLAFTS in Slack, and within 24 hours others in the sales organization had started using it with similar results. John Albert, a business development representative (BDR) who regularly worked past midnight emailing customers, helped co-build it. The rest of the business development team came on board after seeing their teammate get hours back each day.

**A new role.** By the article's date, Sires was product manager of the go-to-market (GTM) team. The job focuses exclusively on identifying problems in how Anthropic's sales organization operates and building Claude-powered solutions to fix them.